Both Inference hooks and the Compliance API serve security, legal, and compliance teams, and both are aimed at Claude Enterprise organizations. They split the timeline between them. Inference hooks act before inference runs, when a request can still be allowed or denied by the organization's AI security server, an HTTPS service that Anthropic calls. The Compliance API covers the period after the fact, when records are retrieved for audit and export.